**Q: Quick one: after the tests pass I send a "write the commit message" request with an empty tools list. Cheaper and cleaner, no?**

It puts the conversation at risk on Claude models with preserved thinking, such as Claude Opus 5.6 or Claude Sonnet 5.6. There, earlier thinking stays valid only while the content sent before it is unchanged, and `tools` comes before all of it. Taking tools out of the array invalidates the thinking already in the conversation, so the request fails the Claude API's prefix check and can get a 400 error.

Resend `tools` exactly as before and add this parameter to that one request:

```json
"tool_choice": {"type": "none"}
```

Tool use is off for that request, and the tool definitions stay the same.